A report query that runs for ten minutes is too slow to answer a tool call made from Claude's code. Put a timeout on your own tool execution, and think about dividing the work into smaller chunks that each finish sooner. The reason is that programmatic tool calling, the Claude API feature built on the code execution tool (`code_execution_20260120` or later), holds a pending call open for only around 4 minutes. If no `tool_result` has arrived by then, Claude's running code is hit with a `TimeoutError`.